**Conformance scenario: needed before Core Maintainer review, or after?**

Writing it before review is encouraged but not required. A Model Context Protocol (MCP) Specification Enhancement Proposal (SEP) can go to Core Maintainer review without its conformance scenario. The hard deadline comes later: a Standards Track SEP that introduces or modifies observable protocol behavior cannot reach `final` until the scenario is in the MCP conformance repository and passes against the SEP's reference implementation, alongside the `sep-NNNN.yaml` traceability file.

Keep this separate from the prototype rule. A SEP needs a working prototype before it can be accepted, while the conformance scenario is a condition for `final`.